**Q: Total newcomer here. The EFS material I've been reading keeps talking about workspaces, but we serve Claude via Amazon Bedrock and I can't line it up with our setup. Am I reading the wrong thing?**

It's the right material with a different frame. The general Enterprise Frontier Safeguards (EFS) pages describe Claude Platform, and they apply to Amazon Bedrock with changes in four areas:

- **Workspaces:** a workspace with EFS on becomes the end customer's Bedrock project, and a workspace without EFS becomes sending requests without a project.
- **Storage:** you set it up through AWS.
- **Safety Case delivery:** Cases, which flag possible misuse found by automated review, come only as files.
- **Safety Case alerts:** you use S3 event notifications.

Apply those substitutions as you read.